**Should I send a throwaway "hello" message to a new Claude Managed Agents session to warm up its sandbox before the real task?**

A warm-up message isn't needed to trigger provisioning. In Claude Managed Agents (beta), each session references an environment, and that environment's sandbox starts provisioning as soon as the session is created. It doesn't wait for the first event, so the first tool call does not wait on the sandbox. Creation and work are separate steps: a session created without `initial_events` is registered and does no work until it receives a user event, yet its sandbox provisioning has already begun. Your first `user.message` can be the real task.